`data-matching` is a component of the Allium plugin for Claude, a plugin for querying blockchain data. It matches an analytical question to the right Allium table, metric, dashboard or realtime endpoint. Its description in the Claude marketplace marks it as "Required when selecting a new data source for a query or analysis."